**Disabling one built-in tool and keeping the others**

Sometimes only one of the tools that Anthropic's control plane gives Claude Code cloud sessions is unwanted. In a self-hosted environment (public beta for Team and Enterprise plans), narrow the deny rule instead of denying the whole Claude Code Remote MCP server. Take each of the three server rules under `permissions.deny`, which are `mcp__Claude_Code_Remote`, `mcp__claude-code-remote` and `mcp__bf7c680d-5fdc-5ef4-b4a0-abadb619bf0a`, and add two underscores followed by the tool's name. Matching is exact and case-sensitive, so all three need the suffix. For the `add_repo` tool, the first rule becomes `mcp__Claude_Code_Remote__add_repo`.